**Q: What decides the install setting for a Plugin when no one has configured it individually? I see a `default_installation_preference` field in Claude's Plugins API, and it's sometimes null.**

That field is the answer for organization marketplaces. `default_installation_preference` is the organization-wide setting given to every Plugin in the marketplace that has no setting of its own. A Plugin with its own setting isn't covered by the default. The named values are `required`, `auto_install`, `available` and `not_available`.

The nulls come from members' personal plugin marketplaces, where the field is null. `GET /v1/organizations/plugin_marketplaces` returns both kinds together unless you filter, so add `owner_type=organization` to see only the organization's marketplaces. A value that the API doesn't yet name is returned as stored, so allow for strings beyond those four.